# Questions from new users of Claude Desktop on Claude for Government

**Why does the person next to me have models that I don't see?**
Your organization assigns you a seat tier, and that tier decides what appears in the model picker, the control for viewing and switching Claude models. A colleague may therefore have a different list. If you both have the same tier and a model is still missing for you, it may need a newer version of Claude Desktop, so update the app or ask your IT administrator to.

**What do "context window" and "token" mean?**
The context window is the amount of a conversation that Claude can hold in view at once. Its size is stated in tokens, and each token is a short piece of text, about a word or a fragment of one.

**Does a long conversation use more of my allowance than a short one?**
Yes. Each message sends the whole conversation until Claude compacts it, which means summarizing the earlier part and continuing from the summary. The longer the conversation has grown, the more of your allowance it uses.

**Why is Claude taking longer to begin its answers?**
Length can be the reason here too. Because the entire conversation goes out with each message until compacting happens, responses in a longer conversation can take more time to start.

**Can I speed things up with fast mode?**
No. Fast mode is a Claude Code feature, and Claude for Government doesn't offer it.